**Q: My RAG answers never match the reference text word for word. Wouldn't the grader in the Claude Cookbook's RAG guide fail all of them?**

It wasn't a string match. In the recorded run of the Retrieval Augmented Generation (RAG) guide (July 2, 2024), the grader was an LLM judge, Claude 3.5 Sonnet, and it graded on substance rather than wording. Generated answers passed when they contained all the critical information from the reference answer and did not contradict it.

Rephrased, shorter and longer answers all passed on those terms. One answer about specifying an API key was more concise than the reference, but it named the same two methods and was marked correct. An answer about temperature added detail and also passed. Extra material carried some risk, though: one answer failed for a claim that the reference didn't support.